A woman who runs a small community organization in a rural district wonders whether the large aid groups she partners with will keep new AI tools to themselves or help groups like hers use them. Prosper Global, a global humanitarian organization running more than 200 programs across 35+ countries, gives one answer in its Q&A with Anthropic. Asked where its Claude deployment goes next, Nayid Orozco, Prosper Global's AI Solutions and Delivery Manager, said the organization works with a wide range of mostly local partners. Orozco sees real opportunity in helping those partners access and use AI too, rather than Prosper Global only using it itself. The reasoning is that local and hyper-local actors are where impact is actually made. Orozco presented this as a direction ahead, with some of it already taking shape.